The web search tool on Claude Platform, which lets Claude look up current web content and cite it, is on for an organization by default. It stays available until an administrator turns it off in the Claude Console at platform.claude.com/settings/capabilities. That same Console page lets the administrator narrow the set of domains that web search covers. A developer whose organization has left the setting alone can add the tool to a Messages API request straight away.